**Q: My QuickBooks export has three rows from one vendor on the same day, each for a different amount. Those have to be duplicate entries, don't they?**

Not necessarily, because that is also how a split transaction looks. According to the QuickBooks reference of the month-end-prep skill in Anthropic's small-business plugin (anthropics/knowledge-work-plugins), a single purchase split across multiple categories appears as multiple rows with the same date and vendor but different amounts, and such rows are not duplicates.

The way to tell is the `TxnID` field. The skill tells Claude to group rows by `TxnID` before flagging any duplicates, since rows that share an ID are splits of one transaction. If your three rows carry the same `TxnID`, they are one purchase.